`claude_args` is the input through which Claude Code Action's automatic PR review examples specify the tools for commenting and reviewing. The basic example and the progress-tracking example in the solutions guide pass an identical `--allowedTools` value:

```yaml
claude_args: |
  --allowedTools "mcp__github_inline_comment__create_inline_comment,Bash(gh pr comment:*),Bash(gh pr diff:*),Bash(gh pr view:*)"
```

The value holds four comma-separated entries: one inline comment tool and three `Bash` entries for `gh pr` commands.